The verification step of `/create-docker-mcp-tunnel`, the mcp-tunnels plugin command that runs an Anthropic MCP tunnel in Docker, starts the stack and searches two logs. The mcp-proxy log should contain one `route configured` line per route, and the cloudflared log should contain four `Registered tunnel connection` lines. Containers take a few seconds, so an empty first result calls for rerunning the greps, not for declaring failure.

```bash
cd "$DIR" && docker compose up -d
sleep 5
docker compose logs mcp-proxy | grep -i "route configured"
docker compose logs cloudflared | grep -i "Registered tunnel connection"
```

`$DIR` is the deployment directory.